**The Sources menu and "Your access" in Claude Data**

The **Sources** menu on a Claude Data artifact, such as a dashboard, is where live sharing (beta) gets turned on. Open the menu and select "Your access" next to each MCP connector. People in your organization then see results from your connections. Check what the dashboard shows before sharing it this way: it runs on your access to the data source, and viewers see the results without access of their own. The beta is on by default on Team plans and off by default on Enterprise plans.